`AnthropicAWS` is the Python client for Claude Platform on AWS, imported from the `anthropic` package. Its `messages.create` method accepts `inference_geo`, and the value `"us"` keeps inference within US data centers at a 1.1x pricing multiplier. This example calls Claude Opus 5.6:

```python
from anthropic import AnthropicAWS

client = AnthropicAWS()
message = client.messages.create(
    model="claude-opus-5-6",
    max_tokens=1024,
    inference_geo="us",
    messages=[{"role": "user", "content": "Hello!"}],
)
print(message)
```

The argument is valid only with Claude 4.6 and later models, and earlier models answer it with a 400 error.